**Q: Long-term plan for Pratham's ATM?**

The ATM, or Anytime Testing Machine, is the practice assessment system built by the education nonprofit Pratham. It uses Claude to generate curriculum-aligned questions, digitize handwritten answers, grade them against rubrics and deliver personalized feedback.

Anthropic's customer story on Pratham gave the organization's three-year goal: to evolve the ATM into a learning and credentialing engine. That engine would recognize competencies that people gain through non-linear pathways, and it would be available to learners worldwide. This was Pratham's own stated goal for the tool, a target to be reached over three years and not a description of what the ATM did when the story appeared.